**Since my Claude usage lands on a Google Cloud bill, I figured Google sets the rate limits too. Is that always so?**

Only on one of the two offerings. Google Cloud manages the rate limits for Claude Models on Google Cloud (Google managed). For Claude Models on Google Cloud (Anthropic managed), Anthropic manages them, although those charges also appear on your Google Cloud bill. The bill therefore doesn't tell you who is in charge of the limits. Check your request host instead: calls to `claude.googleapis.com` belong to the Anthropic managed offering and fall under Anthropic-managed limits, while calls to an Agent Platform host such as `aiplatform.googleapis.com` fall under limits managed by Google Cloud.